**Keeping judgment calls with the manager**

Managers who use Claude Cowork for performance review drafts can have Claude collect and arrange evidence while they keep the evaluation for themselves. The way to draw that boundary is to state in the prompt that the rating is theirs to make, so the draft goes no further than the organized evidence. A sentence that does this is: "Flag where I need to add my own judgment; do not write the rating."